Using a `company_id` such as C_1863863313 directly as the identifier is the final option for finding a company in S&P Global. It comes only after two earlier tries with `get_info_from_identifiers`: first the brand name (xAI), then, if that comes back empty, the legal name (X.AI LLC). Should both names fail, the company might not have been indexed yet. This procedure is given in `sector-seeds.md`, the seed company reference of the S&P Global plugin's funding-digest skill.